**`model`, `max_tokens`, `messages`: all that the vision example sets**

`model`, `max_tokens` and `messages` are the only arguments in Anthropic's Python vision example for the Claude Messages API. The call is the standard `anthropic.Anthropic().messages.create(...)`, and nothing at its top level is specific to images. The picture is a block within the message's `content`.

```python
import anthropic

message = anthropic.Anthropic().messages.create(
    model="claude-opus-5-6",
    max_tokens=1024,
    messages=[
        {
            "role": "user",
            "content": [
                {"type": "image", "source": {"type": "url", "url": "https://platform.claude.com/docs/images/vision-example.jpg"}},
                {"type": "text", "text": "What is in the above image?"},
            ],
        }
    ],
)
```